**What comes back after a Message Batch is deleted?**

*I'm new to the Claude API. When I delete a Message Batch and it works, do I get an empty response, or is there a body I should parse?*

There is a body. A successful call to `DELETE /v1/messages/batches/{message_batch_id}` responds with HTTP 200 and a `DeletedMessageBatch` object holding three fields: `type`, `message_batch_id` and `id`. A response looks like this:

```json
{
  "id": "msgbatch_013Zva2CMHLNnXjNJJKqJ2EF",
  "message_batch_id": "msgbatch_013Zva2CMHLNnXjNJJKqJ2EF",
  "type": "message_batch_deleted"
}
```

When you parse it, read the batch's ID from `message_batch_id`, because `id` is deprecated and always repeats the same value. Keep in mind that only batches that have finished processing can be deleted; cancel an in-progress batch first.